**I'd like to run one probe at deploy time to learn if Claude Fable 5.1 errors on changed history, then skip the other code path. Good plan?**

The probe is easy, but skipping a path isn't safe. Take a conversation that holds a thinking block from Claude Fable 5.1 and change or add `system`. The block now fails the prefix check, since the system prompt differs from when Claude produced it. Send the conversation to the same model with the beta header `thinking-binding-controls-2026-08-01` and `prefix_mismatch_behavior` unset, then see whether you get a 400 error or no error.

The result describes that one request and promises nothing about later ones, so handle both cases. The same test works for Claude Opus 5.5, Claude Sonnet 5.5, and Claude Haiku 5.5.